**Four habits from other REST APIs that mislead in Claude Managed Agents**

Developers who write raw HTTP calls to Claude Managed Agents (beta, header `anthropic-beta: managed-agents-2026-04-01`) often bring assumptions from other services. The API manages agents, which are saved configurations, and sessions, which run from an agent.

**Habit 1: reaching for a different verb or an update URL.** An update is a `POST` to the address that `GET` reads. On `/v1/agents/{agent_id}`, `GET` is GetAgent and `POST` is UpdateAgent. On `/v1/sessions/{session_id}`, the same two verbs give GetSession and UpdateSession.

**Habit 2: looking for separate inbox and outbox endpoints.** One path, `/v1/sessions/{session_id}/events`, carries traffic both ways. A `POST` (SendEvents) hands the session an event such as a user message or a tool result. A `GET` (ListEvents) returns the session's events, one page at a time.

**Habit 3: expecting the server to catch conflicting edits unasked.** UpdateAgent treats `version` as optional. A request that omits it is applied unconditionally, so when two callers edit the same agent, whichever write lands last wins. The conflict check happens only when the caller supplies `version` (1 or higher), and a mismatch then returns 409.

**Habit 4: assuming every resource accepts `DELETE`.** Sessions can be removed with `DELETE /v1/sessions/{session_id}` (DeleteSession) or put away with `POST /v1/sessions/{session_id}/archive` (ArchiveSession). Agents cannot be deleted. The only way to retire one is `POST /v1/agents/{agent_id}/archive`, and that step is permanent.